`sessionThreadId` in Java, `sessionThreadID` in PHP and `SessionThreadID` in C# and Go are the SDK spellings of `session_thread_id`, a field of the `user.interrupt` event in Claude Managed Agents (beta). A session thread is where one agent of a multiagent session does its work, and this field holds the ID of the thread to stop. When the field is absent, the interrupt applies to every thread in the session that has not been archived, and that includes the primary thread.